A `cache_control` breakpoint is a caching marker in a model request, and a model gateway may add only a limited number to calls from a self-hosted Claude Managed Agents server. The allowance depends on `inference.provider`. If you kept the default provider, `anthropic`, and reach the gateway through `ANTHROPIC_BASE_URL`, the gateway should add none. With the `gateway` provider, it can add one at most. Going past either limit can make some turns fail, so configure this before you restart your servers.